**Does running a skill or command in Claude Code make the next turn uncached?**

Normally it doesn't. When you invoke a skill or a command, Claude Code inserts its instructions as a user message at that point in the conversation. Everything before it stays the same, so the prompt cache, which matches the start of each request exactly, still applies. One case can break this: if the skill or command has a `model` value that applies, the invocation can count as a model switch for that turn, and switching models triggers a slow uncached turn.